`/claude-api cost-optimize` and `/claude-api latency-optimize` are two claude-api skill workflows that can follow once a Claude app has an eval. `cost-optimize` cuts spend while quality holds. `latency-optimize` cuts response time under the same condition. At handover, `/claude-api build-eval` directs the user to the matching command if lower cost or lower latency was the reason for building the eval.